# Hand-authored and CAD-generated variant manifests compared

The variant manifest in Anthropic's claude-for-manufacturing plugin lists the design variants for a trade study. The `design-space-explore` skill can generate it from a CAD model, or an engineer can write it by hand. Both kinds follow the same contract, and they differ mainly in the optional fields.

| Field | Hand-authored manifest | Generated from CAD |
|---|---|---|
| `base_model` (optional) | Null | Object with `document_ref`, `name` and `version` |
| `cad_backend` (optional) | No backend | `fusion` |
| Row `document_ref` (optional) | Absent | May point to the variant's document |

The allowed values of `cad_backend` are `fusion` and `none`. Two further header fields are optional as well: `parametric_check`, and `generated_at`, which is either a timestamp with zone or null.

Some rules concern CAD documents specifically. The base model is never modified, so each variant is a new document or a clearly named configuration. Since contract version 4, a row can also have the status `reused_existing`. This applies when a partial batch or a re-run had already left a variant document with the same name and parameter values, and that document was measured and not created again.

The `properties` object on a row holds whatever the model could compute, such as mass, volume and bounding box. Each value states its unit:

```yaml
properties:
  mass: { value: 0.351, uom: kg }
  volume: { value: 130.0, uom: cm3 }
```

When the model cannot compute a property, the property is omitted. Writing `mass: 0` would present the variant as massless when it is really unmeasured, and it would then win any lower-is-better weight criterion outright.